### Notification streams on the v2 MCP runtime

The notification stream is a stream that Claude Code's v2 Model Context Protocol (MCP) runtime holds open to a server on protocol revision 2026-07-28. It carries `list_changed` notifications, which announce changes to the server's tools, prompts, or resources. Claude Code reopens the stream when it closes. If it keeps closing, Claude Code can wait about six hours before the next try, or stop trying for that connection. Until the stream reopens, you keep the last fetched tools, prompts, and resources. Reconnect the server from `/mcp` to pick up its changes sooner.